# Troubleshooting: Tool Results Are Not Being Cleared

**Symptom.** A Claude API request enables tool result clearing (`clear_tool_uses_20250919`), a strategy of the beta context editing feature (header `context-management-2025-06-27`), yet certain tool results seem to remain in the prompt.

**Start with the evidence.** The response field `context_management.applied_edits` shows which edits were applied, naming each strategy by `type` and giving figures on what it removed. Your application's own copy of the history is no guide, since editing happens on the server and your copy stays unmodified.

**Cause 1: the prompt is under the threshold.** Nothing is cleared until the prompt exceeds `trigger`. Left unset, that is 100,000 input tokens. To start sooner, lower it, as in `"trigger": {"type": "input_tokens", "value": 30000}`, or state it in `tool_uses`.

**Cause 2: the minimum could not be met.** With `"clear_at_least": {"type": "input_tokens", "value": 5000}`, the API skips the strategy whenever it cannot clear 5,000 tokens. This is intended behavior: it avoids breaking the prompt cache for a small gain. Without the option, which is unset by default, no such floor exists.

**Cause 3: the tool is excluded.** Any tool named in `exclude_tools` has its uses and results preserved permanently. Check whether the list includes the tool that produces the bulky output. The default is no list.

**Cause 4: the call was answered as running.** A tool call that you answered with `status: "running"` is not cleared, and neither are its results. Changing options will not alter this, because none of them clears such a call.